Sending claude.ai Security posture events to a SIEM (security information and event management system) creates copies that remain after the people named in them have left the organization. Each event that a person caused includes who they were, as a user ID and email address, and where the request came from, as an IP address and user agent. These values from the Compliance API are personal data. Before you collect them, inform everyone who attests to controls on the Security posture page.